A freelance mobile developer named Tobias had a client demo in two hours and a list of bugs still open. He wanted to switch his terminal coding assistant to its quicker setting, but he hesitated over one question: what would happen if his cloud provider turned the request down?

Tobias runs Claude Code on Google Cloud with Claude Fable 5.2, and the setting he had in mind is fast mode. According to Anthropic's changelog entry of November 10, 2026, if Google Cloud refuses fast mode, Claude Code falls back to standard speed. A refusal therefore puts Tobias at the ordinary speed.

To try it, he updates to Claude Code 2.1.322 or later, confirms that he is using the Global, US, or EU region, and enters `/fast` in the terminal.